A user with a question about Rave EDC, Data Connect, or Clinical Data Studio can look for the answer by querying Medidata's platform documentation. Those three are examples of the Medidata products that such queries can cover. The capability that handles this is called Platform Help, and it is part of Medidata's MCP, offered as the Medidata plugin in the Claude marketplace alongside Predictive Site Ranking.